**I'm new to this. I figured my Mac app should start up the Zoom Video SDK first and then go get a token. Is that the right way round?**

It is the other way round in the sequence given by the Zoom plugin, the partner-built Claude plugin for Zoom integrations in Anthropic's knowledge-work-plugins repository. Step 1 of its macOS Video SDK operational sequence reads "Request token from backend." Initializing the SDK is step 2. The plugin's flowchart for the macOS lifecycle agrees: "Fetch token" is the first stage, and it leads to "Initialize SDK". An app following this order asks its backend for the token before it sets up the SDK.